**`name` and `scriptPath` in the `Workflow` tool (TypeScript Agent SDK v0.3.149 and later)**

`name` selects a built-in workflow or one saved in `.claude/workflows/`, and it is resolved to a script. `scriptPath` is the path to a workflow script file on disk, for example the `scriptPath` that a previous run returned. When it is present, `scriptPath` takes precedence over both `name` and `script`, the field for an inline script. Claude Code rejects `scriptPath` with an error when the session's tools don't include `Read`.

```typescript
const input: WorkflowInput = { scriptPath: "/path/to/workflow-script" };
```